To see minor issues or older bugs in a Claude Code review, you have to request them when the review would otherwise hide them, which is the default on Fable models and Claude Opus 5.5 or later at effort levels under `max`. For minor issues, called nits, add `--include-nits` to `/code-review`. For bugs that existed before your change and that it doesn't alter, add `--include-pre-existing`. Either flag works alone, and the two can be combined. Both need Claude Code v2.1.339 or later. This run adds nits only:

```text
/code-review --include-nits
```